**Message token counting in the Anthropic Python SDK**

Message token counting, which counts the tokens in a message for the Claude API, was added to the Anthropic Python SDK in version 0.38.0 on 2024-11-01, alongside PDF support. The SDK's Vertex client, used for Google Vertex, received token counting separately, in version 0.41.0 on 2024-12-17.